`credential_host_not_allowed` reports that a request names a host that no credential may reach. Claude Tag's beta Create Bundle Credential endpoint, `POST /v1/organizations/claude_tag/bundles/{bundle_id}/credentials`, returns it with HTTP status 400 as the value of `error.details.error_code`. A credential is a secret that a Bundle holds for an outside service, and the request's `allowed_hosts` array lists the hosts to send it to.